**Q: I was hunting for a method that returns a `List` of Claude batch results in the Java SDK. What am I supposed to call?**

Results of the Message Batches API come as a stream in the Anthropic Java SDK. Call `client.messages().batches().resultsStreaming(batch.id())`, which returns a `StreamResponse<MessageBatchIndividualResponse>`; each `MessageBatchIndividualResponse` is the outcome of one request. Declare the `StreamResponse` in a try-with-resources statement and handle the responses one by one:

```java
import com.anthropic.core.http.StreamResponse;
import com.anthropic.models.messages.batches.MessageBatchIndividualResponse;

try (StreamResponse<MessageBatchIndividualResponse> results =
        client.messages().batches().resultsStreaming(batch.id())) {
    results.stream().forEach(response -> System.out.println(response.customId()));
}
```

Note the two packages: `StreamResponse` lives in `com.anthropic.core.http`, apart from the batch classes. Responses arrive in any order, so identify each by `response.customId()`.